# Included Servers and Other Options in the HR Plugin: A Comparison

For each connector category, the HR plugin (`human-resources`) in Anthropic's knowledge-work-plugins repository records two things. "Included servers" are the MCP (Model Context Protocol) servers that come pre-configured, and "other options" are further products listed for that category. The categories differ in how those two lists are filled.

| Category | Placeholder | Included servers | Other options |
|---|---|---|---|
| Calendar | `~~calendar` | Google Calendar | Microsoft 365 |
| Chat | `~~chat` | Slack | Microsoft Teams |
| Email | `~~email` | Gmail, Microsoft 365 | — |
| Knowledge base | `~~knowledge base` | Notion, Atlassian (Confluence) | Guru, Coda |

Calendar and chat share a pattern of one included server and one alternative. Google Calendar is paired with Microsoft 365, and Slack is paired with Microsoft Teams.

Email and knowledge base each come with two included servers, yet they differ in the second column. The email category has Gmail and Microsoft 365 and names no other option, whereas the knowledge base category has Notion and Atlassian (Confluence) and adds Guru and Coda as alternatives.

Microsoft 365 holds a different status depending on the row. It is an included server for email and an other option for calendar.

Three categories are absent from the table above because they follow the opposite pattern. ATS (applicant tracking system), HRIS (human resources information system) and compensation data have no pre-configured MCP server in the HR plugin, which lists only other options for them.